**Q: Seeing `Concurrent subagent limit reached` in my Claude Agent SDK message stream. What produces that?**

That text comes from the concurrency limit, which controls how many subagents run at the same time. When the limit is hit, Claude Code refuses to spawn another subagent and returns that message. You see it as a `tool_result` block in the stream, and Claude gets the identical block as the result of its Agent tool call.

The limit is set by the `CLAUDE_CODE_MAX_CONCURRENT_SUBAGENTS` environment variable, passed through the `env` option, for example with the value `"5"`. By default, up to `64` subagents can run at once. This describes TypeScript SDK v0.3.219 and Python SDK v0.2.127 and later; on earlier releases some subagent limits are missing or default differently.